A non-rectangular zone on a plant floor can appear on the daily map in one of two ways. If the layout stores the zone's outline points, the shape follows them; otherwise the zone's bounding box stands in for it. Machines get no such treatment, since each one is a box regardless of its true form, and a single line tells readers that positions are schematic and not to scale. These drawing conventions come from the floor schematic in the `daily-production-report` skill of the Claude for Manufacturing plugin.